Partners reviewing a deal may want to see returns in base, upside and downside cases, how results shift with growth and the exit multiple, what the risks are, and where comparable public companies trade (a comps table). The workbook can also carry frozen panes, conditional formatting, a deliberate color scheme and formulas that work. A user can list every one of these items in the request when asking Claude to create an Excel investment model.